**Q: How do I get the Claude app into Slack for Claude Tag? Can any member install it?**

The app is in the Slack Marketplace at claude.com/claude-for-slack. You can also reach the listing by clicking **Add the Claude app** on the Claude Tag setup page at `claude.ai/admin-settings/claude-tag`. On the listing, click **Add to Slack** and approve the permissions.

In most workspaces, only a Slack admin can install the app, so a regular member will usually need to send the request to one. On Slack Enterprise Grid the process differs: installing takes two Slack actions. Installing is the first part of pairing your workspace with a Claude organization, which must be on a Team or Enterprise plan to use Claude Tag.